Nadia's team is adding third-party interactive panels to its in-house AI assistant. She drafted her own safety checklist from memory and suspects that it misses whole categories.

If the panels arrive over the Model Context Protocol (MCP), her assistant is a host for MCP Apps, the official extension for interactive user interfaces over MCP. One success criterion of the MCP Apps Working Group is that conforming hosts implement the documented sandboxing, permissions, content security policy, and auditability requirements, verified by the conformance suite. Nadia can reorganize her checklist under those four headings and consult the specification in the modelcontextprotocol/ext-apps GitHub repository. The group's charter (initial version 2026-05-21) lists both the conformance work and the formalizing of the security model as In Progress, so she should follow the repository's issues and pull requests as well.